**`The proxy setting isn’t a valid URL` in a Claude Desktop SSH session**

This message, or a failure that persists once proxy or CA variables are in the remote `~/.claude/settings.json`, can mean that a second file on the Linux remote machine defines the same variable. That file's value can win over the `settings.json` value, so the edit has to happen in that file. Examples include `~/.bashrc`, `~/.zshenv` and `/etc/environment`. To see whether the remote environment carries a proxy or CA variable, run this from your computer, substituting your host for `devbox`:

```bash
ssh devbox env
```